**Q: Does storing a new connect token on Docker Compose keep a copy of the previous one? I assumed so. Claude Enterprise MCP tunnel.**

It doesn't: the step replaces the token stored in `data/connect-token`. Make sure that your secrets manager holds the old token first, and keep it there until it is revoked. Then run this from the deployment directory:

```bash
(
  sudo -v && printf 'Connect token: ' && read -rs TOKEN; echo
  [ -n "$TOKEN" ] && printf %s "$TOKEN" |
    sudo install -m 0400 -o 65532 -g 65532 /dev/stdin data/connect-token &&
    sudo ls -l data/connect-token
)
```

The file gets mode `0400`, with owner and group `65532`. The write succeeded if the listing shows the current time and a size above zero.